A board-game café is about to build a rules referee on the Claude API. The lead developer plans to write the prompt code first and deal with repeated processing of the rulebooks "later, as a quick add-on."

The feature that fits is prompt caching, and it needs to be in the design from day one. It works as a prefix match: a request reuses cached content only as far as its opening portion, the prefix, is unchanged. A change anywhere in the prefix invalidates everything that follows it.

For the referee, this rule decides the layout of the prompt-building code. The rulebooks go early because they stay fixed, a `cache_control` marker (called a breakpoint) closes that stable part, and the player's current question comes after it. With the question placed above the rulebooks, each new question would invalidate all the rulebook text behind it.